A 3D-printing shop lets a Claude agent draft customer quotes, and the print-time estimate comes from slicing software on the shop's own machine. The Java backend can produce the number but has no path yet for handing it back.

In Claude Managed Agents, a function that your code runs for the agent is a custom tool, and its output returns as an event sent through the Java SDK's `client.beta()` namespace. Read the request event's `evaluated_permission` before anything else: confirm an `ask` before running the slicer, and neither run nor answer a `deny`. For a permitted call, build the result, add it to `EventSendParams`, and send it to the session:

```java
client.beta().sessions().events().send(session.id(), EventSendParams.builder()
    .addEvent(BetaManagedAgentsUserCustomToolResultEventParams.builder()
        .customToolUseId("sevt_abc123") // id of the agent.custom_tool_use event
        .addTextContent("Estimated print time: 6 hours.")
        .build())
    .build());
```